**The `--bare` flag in Claude Code**

`--bare` tells Claude Code to skip auto-discovery of hooks, skills, plugins, MCP servers and the CLAUDE.md file. What remains is Claude with the Bash, file read and file edit tools, plus anything you pass explicitly through a flag like `--settings` or `--mcp-config`. Every CI machine then begins from the same setup, and startup is faster. Bare mode does not use your subscription login, so set `ANTHROPIC_API_KEY` before running it.